Terms, bucket, workspaces: a company serving Claude to customers handles these three items once at the organization level. The terms are accepted, the company's bucket is connected, and the workspaces are created. Every path for bringing customers on starts from that point. This one-time stage is the organization setup for offering Enterprise Frontier Safeguards (EFS), a beta offering that needs Anthropic's approval.